Measured figures for how long a task takes may already be sitting in data the application has saved. If every Claude API call was recorded with its time and its `usage` object, grouping those entries by task yields genuine numbers, and nothing is billed for looking at them. No other evidence about latency is cheaper to obtain. These records are the application's own timing logs.